**Q: My tooling queries a Claude Code cloud session over its connection for settings and hooks. Responses got thinner and some calls are refused. Did the session lose its config?**

No. Claude Code 2.1.325 (November 13, 2026) changed what such requests get back: asking for settings, permission rules, hooks or status over a cloud or self-hosted session's connection returns less or is refused. What applies inside the session was left unchanged. A short or refused response therefore doesn't mean the session's settings, rules or hooks stopped working. Your tooling should be ready for partial answers and refusals on both cloud and self-hosted sessions.